**Q: I keep going back and forth on this. When I write the trigger wording for a skill in Anthropic's Small Business plugin, should I worry more about it firing too often or too rarely?**

Worry more about it firing too rarely. The plugin's skill authoring reference advises leaning toward over-triggering in the description, the frontmatter paragraph that decides whether a skill fires.

Its reasoning compares the cost of the two mistakes. A skill that fires when it wasn't needed costs one sentence. A skill that stays silent when it was needed costs the business owner their afternoon, and the owner then concludes that the whole thing doesn't work. Because the second failure is much more expensive, the description should err on the side of firing.